To spot potential vulnerabilities in a project at the planning stage and suggest mitigations, Anthropic's security team built a tool that read a project's design document and checked it against the MITRE ATT&CK framework. Jason Clinton, Anthropic's Deputy CISO, wrote on July 21, 2026 that this was among the team's earliest automations: a simple Claude Opus-powered web application for the project security review, or PSR.